**Switching from `us.` to `global.` profiles on Amazon Bedrock**

Cross-region inference profiles whose IDs begin with `us.anthropic.` are what a self-hosted Claude Managed Agents server targets on Amazon Bedrock by default, since it adds that text before every model ID. For one model only, an entry such as `claude-opus-5-6: us.anthropic.claude-opus-5-6` under `inference.model_id_overrides` states the ID to send. For a different profile family, such as `global.anthropic.`, put the new value in `inference.model_id_prefix`.